**Q: I was browsing the Zoom plugin in anthropics/knowledge-work-plugins and found a folder called video-sdk/linux. What is it for?**

A: It is a skill in the partner-built Zoom plugin for Claude, stored at `partner-built/zoom-plugin/skills/video-sdk/linux/SKILL.md`. The skill gives Claude guidance for developing with the Zoom Video SDK on Linux. It covers headless bots written in C++, applications that capture or inject raw audio and video, custom UI integrations with Qt or GTK, and Docker support. Its front matter marks it `user-invocable: false` and lists six trigger phrases:

```yaml
user-invocable: false
triggers:
- linux video sdk
- zoom linux
- raw data linux
- qt zoom
- gtk zoom
- virtual audio linux
```